Accountants have their own Intuit option in Claude, apart from the Intuit QuickBooks plugin that replaces the older QuickBooks connector. As of the December 7, 2026 Claude changelog, this separate plugin is in beta in the US and is added from Plugins. Its name is Intuit Accountant Suite.